**The `search_result` content block (Claude Messages API)**

`search_result` is a content block type in the Claude Messages API. Along with `type: "search_result"`, it has a `content` array made of text blocks, a `source` string and a `title` string. Two more fields are optional: `cache_control`, and a `citations` configuration object that can hold an `enabled` boolean.

```json
{
  "type": "search_result",
  "source": "https://example.com/help/returns",
  "title": "Return policy",
  "content": [{"type": "text", "text": "Items can be returned within 30 days."}],
  "citations": {"enabled": true}
}
```